Output first, input afterward: reasoning produced in the middle of a Claude tool loop is charged in that order. Picture an agent on Claude Fable 5.1 that fetches a product record, thinks about the sales figures, fetches a supplier record and answers. The thinking about the sales figures counts as output when it is written, and it counts as input through the remainder of that turn. The feature behind these mid-loop rounds is interleaved thinking, which is part of adaptive thinking.